**Q: How will tools from my MCP servers be named in the TypeScript Agent SDK? Built-in ones have fixed names like `Bash`, so I'm not sure what to expect.**

MCP (Model Context Protocol) tools don't have one fixed name in the TypeScript Agent SDK. Their names are dynamic and follow the pattern `mcp__<server>__<tool>`: the prefix `mcp`, the server's name and the tool's name, joined by double underscores. A server named `inventory` with a tool named `lookup` would appear as `mcp__inventory__lookup`.

All of these tools share one input type, `McpInput`:

```typescript
type McpInput = {
  [k: string]: unknown;
};
```

It is an object with string keys and values of type `unknown`, whichever server or tool is being called.